**I assumed workload authorization grants replace storing user tokens in vaults, so I'm planning to migrate every agent. Right move?**

No, the two approaches cover different cases in Claude Managed Agents. Ask whom each agent acts for. A workload authorization grant (WAG) lets an agent reach an MCP server under its own identity, so it fits an agent that doesn't act for any one user, such as one that triages all new support tickets. An agent that acts for a specific person, for example to read that person's email, should keep using that user's token stored in a vault. Migrate only the first kind. WAG is also in beta on the Claude API and available by request, so your organization needs access first.